**Q: Our scripted Claude Code runs spin up lots of subagents and hit `Request rejected (429)`. What are my options?**

A 429 in Claude Code means that your API provider, gateway, or proxy is limiting requests. You can raise the limit or lower the load.

To raise the limit, open your provider console, check the active limits, and request a higher tier if you need one.

To lower the load, reduce concurrency. Avoid running many subagents in parallel, or switch to a smaller model for high-volume scripted runs:

```text
/model
```

Run `/status` as well to confirm the active credential, since a stray `ANTHROPIC_API_KEY` in the environment can send requests through a low-tier key instead of your subscription.